**Per-workspace reports that add up to less than the organization total**

A script fetches a Claude Console organization's workspaces, then runs one cost query per ID through the `workspace_ids[]` filter of the beta Usage and Cost Analytics API. If the default workspace has spend, the sum falls short, because the script never queried it. List Workspaces omits the default workspace from its response in a plain call. To have it listed with the rest, the script must pass `include_default=true`.